**Q: How does the head of Morgan Stanley Fund Services think AI agents affect the business model?**

Jessica Zoob, Chief Executive Officer of Morgan Stanley Fund Services (MSFS), which provides back-office operations for hedge funds, gave her view in Anthropic's December 18, 2026 article. "AI agents have the potential to fundamentally change the economics of fund administration," she said. Her reasoning was that every new client and layer of complexity has historically meant more manual work. "With Claude, we can start to break that link—absorbing complexity into our workflows so we can grow with our clients and serve them better and faster." She framed this as a potential and a start.